A gardening-advice service lets its agent prune outdated seasonal tips from its saved notes. Before allowing real removals, the developer wants to see what would go, and has begun a script that compares directory listings before and after each run.

A dry-run setting already exists. In Claude Managed Agents self-hosted sandboxes (beta), the SDK's `EnvironmentWorker` syncs memory stores, the Anthropic-held files attached to a session. Its Python option `memory_sync_deletions` defaults to `"enabled"`, which deletes a file from the store once a later sync confirms it is still gone locally. The value `"log_only"` runs those same checks but only logs what it would delete.

```python
EnvironmentWorker(client, workdir="/workspace", memory_sync_deletions="log_only")
```

The developer can read the worker's logs to audit the would-be deletions, then switch to `"enabled"` once they look right. Uploads and downloads continue normally during the audit. TypeScript calls the option `memorySyncDeletions`.